An engineer preparing for a job interview at a developer-tools company wants to know who started it, when, and which languages and systems he would probably be working with. The company is Warp, maker of an AI-powered terminal and agentic development environment.

According to the company profile in Michael Segner's August 26, 2026 article on claude.com, Warp was founded in 2020, and its founder is Zach Lloyd, who is the CEO. The profile lists five items in its technology stack: the programming languages Rust and Golang, GitHub Actions, Oz, and the Claude Platform. Oz is Warp's internal agent orchestration platform, where scheduled agents such as its "update triage" agent run. GitHub Actions appear in the same workflow: a GitHub Action fires Warp's issue triage agent whenever someone files a new GitHub issue.